A JWKS, the set of public keys Anthropic uses to verify JWT signatures, is part of what you need before configuring Workload Identity Federation for the Claude API. Your identity provider must be OIDC-capable and offer a reachable JWKS endpoint; for an air-gapped cluster, a JWKS document you can paste serves instead. Two further requirements apply: you hold the admin role in your Anthropic organization, and the workload is able to obtain an identity token from that provider.